A cloud operations engineer named Priya pastes generated code straight into files. Her script around the Claude API includes a homemade cleanup step that deletes introductory sentences and closing notes, and she wants to test whether a better prompt makes that step unnecessary.

The prompt evaluation example in Claude Academy's "Building with the Claude API" course is built around the same goal. The prompt being evaluated helps users write three types of output for AWS use cases:

- Python code
- JSON configuration files
- Regular expressions

Its key requirement is that a request for help with a task returns clean output in one of these formats, with no extra explanations, headers or footers. Priya can adopt that requirement as her own target, write a starting prompt, and generate test tasks that cover all three formats to see how well the prompt meets it.